**I heard the Claude Managed Agents tool config became a union in the SDKs. My Python passes plain dicts. Do I have to rewrite them?**

No. In the typed SDKs, each `configs` entry of `agent_toolset_20260401` is a member of a union discriminated by `type`. There are eight members, one per built-in tool, with names such as `BetaManagedAgentsBashToolConfigParams` and `BetaManagedAgentsWebFetchToolConfigParams`. Python dicts holding just `name`, `enabled` and `permission_policy` are unchanged by this, and the same holds for the equivalent literals in TypeScript and hashes in Ruby.

```python
configs = [
    {"name": "bash", "permission_policy": {"type": "always_ask"}},
    {"name": "web_fetch", "enabled": False},
]
```

Go, Java, C# and PHP are the languages where entries must be built from the per-tool types.